**`kind()` and `ApiErrorKind` in the Claude API Rust SDK**

`kind()` is a method on the API error held in `CallError::Api`. It returns an `ApiErrorKind`, such as `ApiErrorKind::RateLimit`, that code can compare directly. Together with the `CallError` variant, it is the basis for branching on failures in the Rust SDK. The error's message text should never be matched. One `use` line imports both types.

```rust
use anthropic::{ApiErrorKind, CallError};

if let Err(CallError::Api(error)) = client.messages().create(params).await {
    if error.kind() == ApiErrorKind::RateLimit {
        eprintln!("Rate limited: {error}");
    }
}
```